Does the tool fetch a forecast, historical records, or the conditions right now? Someone reading a Claude API tool definition cannot tell from the single word `weather`, which states a topic and stops there. The aim when naming a tool for Claude is specificity, meaning a label that says what the tool actually does. For a tool that returns present conditions, that aim leads to `get_current_weather`, the better of the two names.